Darnell works in corporate strategy, and his leadership team has asked for slides showing where the company stands against its rivals, what each rival is doing and what it all adds up to. He has notes but no structure for the presentation.

The Market Researcher plugin in the Claude marketplace includes a component for this, `competitive-analysis`. It is a framework for building competitive landscape decks, and it covers four areas: market positioning, competitor deep-dives, comparative analysis and strategic synthesis. Those line up with Darnell's brief, from where his company sits through to the overall conclusion. The plugin's listing says to use `competitive-analysis` when the user asks for a competitive landscape, so Darnell should phrase his request in those terms.